`<streamable-http-url>/server-card` is the location that SEP-2127, a Model Context Protocol (MCP) proposal created on 2026-01-21, reserved as the recommended place to host an MCP Server Card. A Server Card is a metadata document that describes an MCP server so clients can discover it before connecting. The path is a recommendation only, and a card can be hosted at any unreserved URI.

```text
<streamable-http-url>/server-card
```